Marcus came to the Model Context Protocol (MCP) from years of running Kubernetes clusters. He expects early-stage protocol features to come and go faster than settled ones, and asks why MCP's retirement rules seem to ignore maturity.

SEP-2596, MCP's feature lifecycle and deprecation policy created 2026-04-17, draws the same comparison. The Kubernetes deprecation policy sorts features into alpha, beta and GA tiers and gives less mature ones shorter windows. SEP-2596 instead uses one twelve-month floor for all Active features. It acknowledges the cost with a real case: JSON-RPC batching was added in revision `2025-03-26` and removed in `2025-06-18`, and Kubernetes-style tiers would have permitted that reversal without a year-long deprecation. Marcus should not carry his Kubernetes assumptions over, because SEP-2596 left an Experimental tier to a follow-up SEP.